Developer API keys are accepted by the Claude Platform APIs that call Claude, with Messages, Files, and Managed Agents as examples. They come in several types, including personal keys and service account keys (a service account is a named identity in an organization that isn't a person). The Claude Console drops the word "Developer": it labels such a key an "API key" and shows these keys on its **API keys** page.